Service-level cost breakdowns are what the legacy Cost API returns from `/v1/organizations/cost_report`. It tracks three cost types: token usage, web search and code execution. Only one time granularity exists for this endpoint, daily (`1d`), whereas the companion usage endpoint also offers `1m` and `1h` buckets. Priority Tier costs are not included. The Cost API is part of the Usage and Cost API, supported for Claude Console organizations; the Usage and Cost Analytics API (beta) is the choice for new integrations.